An engineer at a game studio is tired of configuring Claude by hand for each project's Slack channel. She plans a script that applies the studio's standard settings, and before writing it she wants to know whether her company can use such an interface at all.

The interface for this is the Claude Tag API, which scripts or Terraform configuration can call to set how Claude behaves. Two conditions matter for her plan. First, only Claude Enterprise organizations have access, so she should confirm that the studio is one. Second, the API is in beta, and its beta header is:

```
experimental-claude-tag-2026-10-21
```

Once her script is the main source of settings, she can also ask an organization owner to turn on Claude Tag read-only mode, an organization setting that stops most manual changes in claude.ai and Slack.